**Our registry redirects plugin zip downloads to a different storage host. Claude Code passes my Authorization header along, right?**

It doesn't. When a plugin archive download is redirected off the archive URL's origin (its scheme, host, and port), Claude Code sends the redirected request without your configured headers. That covers both the static `headers` values and the output of a `headersHelper`, the command that prints headers as JSON.

Where you configured them makes no difference: headers from the marketplace's `url` source and headers from the plugin's own entry are both left off the redirected request. So if `https://registry.example.com/plugins/my-plugin-2.1.0.zip` redirects to another host, that second host receives none of them, including `Authorization`.